A developer who wanted agents to refine their memory between sessions on the Claude Platform had to request access as of May 19, 2026, because the feature that does this, dreaming, was a research preview. Public beta was the status Anthropic gave on that date for three related features: memory, outcomes (rubric-based grading of agent work), and multiagent orchestration (delegation from a lead agent to specialists). These were all part of Claude Managed Agents.